An operations analyst has been typing today's date into the prompt of her shift-scheduling assistant, built on Claude through Vertex AI, every time she starts it. By afternoon the time she typed is stale, and sometimes she forgets to update the date at all.

A date/time tool function replaces that habit. A tool function is a plain Python function that is executed when Claude determines it needs extra information. This one returns the current date and time:

```python
from datetime import datetime

def get_current_datetime(date_format="%Y-%m-%d %H:%M:%S"):
    if not date_format:
        raise ValueError("date_format cannot be empty")
    return datetime.now().strftime(date_format)
```

The `date_format` parameter is a format string that controls how the date appears, and an empty one raises a `ValueError`. To let Claude call the function, she still has to describe it with a JSON schema and integrate it into her chat system.